**I read that Postgres and Redis are "included" in Managed Agents cloud sandboxes. So they're up and listening when the agent begins, right?**

Included means installed, not running. A cloud sandbox in Claude Managed Agents (beta) has the PostgreSQL 16 server with its `psql` client and the Redis 7 server with its `redis-cli` client, but neither server runs by default. If the task needs one of them, the server has to be started before the client or your application can connect to it.

SQLite is the third database on offer, and it arrives differently: through language bindings, such as Python's `sqlite3` module.

```python
import sqlite3
```

All of this describes `cloud` environments; self-hosted sandboxes have whatever your worker provides.